**Q: I manage a web team. How does Netomi think my job changes if the site can reason for itself?**

Justin Wexler, President of Netomi, drew a before-and-after contrast. Today, he said, digital teams spend much of their time designing pages, mapping customer journeys, and optimizing individual conversion points. They decide how customers should experience the brand long before those customers arrive. In his view, the role changes when the experience itself can reason, as Netomi intends with its Agentic Digital Experience (ADX) product. Teams then define three things: what the brand stands for, what it wants to achieve, and the trade-offs it is willing to make.